For a scheduled run of a Claude Managed Agents deployment, success and failure are defined by one question: was a session created? When none was, the webhook is `deployment_run.failed`, and the explanation sits in the `error.type` and `error.message` fields of the fetched deployment run. When one was, the webhook is `deployment_run.succeeded`. The fetched run then supplies a `session_id`, and subscribing to that session's events is how you watch what the agent goes on to do.